`/steward` is the Claude Code command that starts a watch on a pull request that is already open. A watch is the ongoing work that Claude does on a pull request from your session. The related command `/ship` differs in where it begins: it opens the pull request or merge request itself, with Claude reviewing the change and then continuing to work on it.